**I'm new to Wix apps and can't tell which kind of extension my feature should be. Do I need to work that out before using the Wix plugin for Claude?**

You don't have to decide it yourself. The Wix plugin for Claude includes an orchestrator skill, which is a skill that coordinates the work on your request. According to the plugin's listing, it does three things. First, it automatically determines the right extension type for your use case. It then spawns implementation sub-agents, the helper agents that carry out the build. Finally, it validates the result.